A token beginning `sk-ant-oat01-` on a row that reads `(active) * Profile (user_oauth) [via active_config]` is how an OAuth sign-in shows up when the Claude Platform `ant` CLI describes its credentials. In an example for the `default` profile, the config directory is `~/.config/anthropic`, the profile config is `~/.config/anthropic/configs/default.json`, and the credentials file is `~/.config/anthropic/credentials/default.json`. A further row lists the workspace ID `wrkspc_01...` followed by its name, such as `(Engineering)`. The command that produces this report is `ant auth status`.